A script that tunes a Claude-powered parts-catalog search assistant holds all its progress in memory and saves a summary when the last round finishes. Its author wonders what a dropped connection in round eight would leave behind. With this design, the answer is nothing to resume from.

Eval hill-climbing, the loop of changing a Claude app and re-running a fixed eval, is meant to survive interruption. A new session should be able to read `_state.json` and the per-round `vN/` directories and pick up exactly where the old one stopped.

That only works if state is written after every round. Saving at the end protects only the loops that finish. The fix is to move the save inside the loop, so that `_state.json` is updated as each round completes and an interrupted session loses at most the round in progress.